**Decision guide: which Claude Code control fits a run that stalls or ends too soon**

Match the symptom to the control. Check the installed version first with `claude --version`.

| Symptom | What to look at | Release |
|---|---|---|
| Overloaded (529) requests are retried too quickly | `CLAUDE_CODE_OVERLOADED_RETRY_BASE_DELAY_MS` | 2.1.292 |
| A local MCP server has trouble with the newer protocol | `MCP_PROTOCOL_NEGOTIATION=legacy` | 2.1.292 |
| Sandboxed interpreter commands with an env var prefix prompt for permission | Where strict sandbox mode is set | 2.1.292 |
| Claude stops before a Stop hook's condition is met | Upgrade | 2.1.294 |

**Retries.** The environment variable arrived on October 6, 2026. It sets a longer base delay for the backoff, the wait between attempts, when a 529 request is retried.

**MCP.** In 2.1.292, local (stdio) servers began negotiating protocol version 2026-07-28 by default on all installs, Bedrock, Vertex and Foundry included. The `legacy` value opts out. A slow start alone may not call for it: a stdio server that ignores the newer check is remembered for 7 days after one slow connect and is then connected the older way without the wait.

**Sandbox.** Auto-allow was improved so that a command like `FOO=bar python3 app.py` runs unprompted. The condition is that strict sandbox mode is set in user, managed or `--settings` settings.

**Hooks.** On October 8, 2026, version 2.1.294 improved the judging of `prompt` hooks on Stop and SubagentStop that read as instructions, such as "Carry on if the build is broken". Claude became less likely to stop early as a result.